You don't need to assemble a memory directory's path by hand in a self-hosted Claude Managed Agents (beta) sandbox, because the API reports it. Each memory store attached to a session is copied locally into one directory shaped like `/mnt/memory/<store>/`; `/mnt/memory/user-preferences/` is a typical result. The complete path comes back on the session's memory store resource, in a field that C# and Go call `MountPath`, Java and PHP call `mountPath`, and the API names `mount_path`.